**We upload files, run overnight batch jobs, and want to try managed agents later. Would all of that work through Claude Platform on AWS?**

All three were included from launch day. On May 11, 2026, Claude Platform on AWS, which runs the Claude API on Anthropic-managed infrastructure with AWS billing and IAM authentication, offered these through native AWS endpoints:

- the full Messages API
- the Files API
- the Message Batches API
- Claude Managed Agents
- Agent Skills
- code execution
- tool use

Your uploads map to the Files API, the overnight jobs to the Message Batches API, and the agent experiment to Claude Managed Agents.